**Supplying context data through MCP**

An AI application may need the contents of a file, some database records or an API response as background information. A Model Context Protocol (MCP) server can expose data sources like these, and a client fetches them by calling `resources/read`. The server primitive for this kind of contextual data is called resources, and it sits beside tools, which perform actions, and prompts, which are templates.